The file `video-rendering.md` is a Windows example for the Zoom Video SDK. It belongs to the Zoom plugin in Anthropic's `knowledge-work-plugins` GitHub repository, at `partner-built/zoom-plugin/skills/video-sdk/windows/examples/video-rendering.md`. Titled "Video Rendering with Canvas API", it gives C++ code for subscribing to video and displaying it with the Canvas API, the interface that lets the SDK render video directly to an application's window. The Zoom plugin itself is a Claude plugin for planning, building and debugging Zoom integrations.